**Our team calls the Claude API from backend services, and several of us run Claude Code with an API key. Which of these does Access Transparency pick up?**

Both are covered surfaces. On the Claude API at `api.anthropic.com`, coverage includes prompts, completions, and data embedded directly in the API inputs. Claude Code qualifies when it uses an API key, because its traffic counts as Claude API traffic.

"Covered" has a specific meaning here: once Access Transparency is enabled, a human at Anthropic accessing that content produces an `anthropic_access` event in your Compliance API Activity Feed. Some APIs on the same host are excluded, namely the Message Batches API and the Files API.